**Comparison: how a Claude refusal surfaces in four kinds of integration**

The same event, a safety check declining a request, reaches code differently depending on how the app talks to Claude Platform.

| Integration | What happens | What the code does |
| --- | --- | --- |
| Messages API, complete response | `stop_reason` is `"refusal"`, and output may be absent or partial | Checks `stop_reason` first, drops partial output, and shows the explanation or its own message |
| Messages API, streaming | The refusal can arrive after text is already on screen | Handles streaming refusals in addition to the basic check |
| Messages API with Resumable Messages on | The interrupted block is left out of `content`, and a resume token can be returned | Can use the token to resume on another model |
| Managed Agents | The agent's turn ends and the session goes idle | Inspects the idle event |

Streaming deserves attention in interface design. A chat window may have rendered several sentences before the refusal comes, and partial output from a refused response is meant to be discarded. The text that takes its place is either the `explanation` from `stop_details` or wording that the app supplies.

Resumable Messages changes which token the app receives. The token for resuming on another model replaces the fallback credit token, which hand-written retries otherwise redeem to avoid paying for a second cache write. The resume token is not guaranteed on every refusal.

For Managed Agents, two fields of the idle event count. The turn was refused when either `stop_reason` or `stop_details` has the type `refusal`, so the handler should read both.